For a ski-trip planner, replies have to appear word by word, and conversations run for many turns. Its developer assumes that Claude's reasoning is available only in non-streamed responses, so the stream handler discards everything except answer text and rebuilds history from that text.

The assumption is wrong. On the Claude API, thinking blocks and redacted thinking blocks, the two block types that come with the thinking feature, can both be streamed. An application can also send both back to the API. The handler should collect these blocks as they arrive and include them in the conversation that it returns.

Usage needs care while streaming: `output_tokens_details`, which holds `thinking_tokens`, arrives only in the final `message_delta` event. As for the blocks that go back, those that stay in the context are billed as input tokens, and a block that the API strips or drops isn't billed.